**`askUserQuestionTimeout` in Claude Code**

`askUserQuestionTimeout` is the Claude Code setting that lets an unanswered multiple-choice question from the `AskUserQuestion` tool eventually close, so Claude continues without you. It accepts `60s`, `5m`, or `10m`. Put it in your user `settings.json`, or change the **Question auto-continue timeout** row in `/config`.

```json
{
  "askUserQuestionTimeout": "5m"
}
```

Without it, questions stay open until answered. The setting covers only `AskUserQuestion`'s multiple-choice questions. It has no effect on a question asked in a background session, in screen reader mode, or while the session is connected to Remote Control; those keep waiting for you.